**Greying out options in a model picker**

Photographers use a stock-submission app in which Claude uploads captions and keywords on agency websites. The admin screen offers a model dropdown filled for Claude Platform on AWS. A new edition will run on Microsoft Foundry (hosted on Azure), and the front-end developer must decide which options to disable.

The app drives those sites with the browser use tool, the client toolset `browser_toolset_20260801` sent through the Messages API. Four models that Claude Platform on AWS lists for the tool are missing from the Microsoft Foundry (hosted on Azure) list: Claude Fable 5.2, Claude Fable 5.1, Claude Fable 5, and Claude Opus 5.6. She disables those four. Seven remain selectable: Claude Opus 5.5, 5, and 4.8; Claude Sonnet 5.6, 5.5, and 5; and Claude Haiku 5.5. Microsoft Foundry (hosted on Anthropic) has a different list, so the rule applies only to the Azure-hosted edition.